An Electron app that needs audio, video, chat, share or participants controllers in a Zoom meeting sets them up at the end of the join sequence. After calling the join/start meeting API, the app first waits for in-meeting callbacks, and only then initializes the controllers it requires from those five. That order is set out in the Join Meeting Pattern for the Electron Meeting SDK, an example included in the partner-built Zoom plugin for Claude in the anthropics/knowledge-work-plugins GitHub repository.